Mateo leads a four-person game studio on Claude Team. The studio bought API credits earlier, and now the plan deposits its own monthly amount too. He wants to know which money gets spent first, and why the balance fell on a day when he ran nothing.

For usage they cover, the monthly API credits from a Max, Ultra, or Team plan are spent before any purchased credits. The studio's purchased balance is drawn on for that usage once the monthly credits are gone.

The drop has a simple explanation: the credits are shared across the linked Claude Console organization. Everyone with an API key in that organization draws from the same balance, so a teammate's dialogue-generation job counts against it. To limit usage by project or teammate, Mateo can set workspace spend limits in the Console.